**Could someone paste a working curl command for renaming External Storage on the Claude API? I'd like something to copy.**

This request to the beta Update External Storage endpoint sets the display name to `x`:

```bash
curl https://api.anthropic.com/v1/organizations/external_storage/$EXTERNAL_STORAGE_ID \
    -H 'Content-Type: application/json' \
    -H 'anthropic-version: 2026-10-21' \
    -H 'anthropic-beta: efs-2026-10-01' \
    -H "Authorization: Bearer $ANTHROPIC_API_KEY" \
    -d '{
          "display_name": "x"
        }'
```

Set `EXTERNAL_STORAGE_ID` to the storage's ID, which starts with `estrg_`, and `ANTHROPIC_API_KEY` to your key, which is sent as a Bearer token in the `Authorization` header. Swap `x` for the name you want, between 1 and 255 characters. This form targets `api.anthropic.com`; Claude Platform on AWS uses a different host and AWS request signing.